**The "Lay the groundwork" advice in AI Fluency for Scientists**

"Lay the groundwork" is a part of the Claude Academy course AI Fluency for Scientists (beta). It advises doing two things before giving an AI your work: developing a plan for how you will collaborate with it, and deciding what data you feel comfortable sharing with it. Learners finish this part with an understanding of different approaches for collaborating with AI and with rules for what they want to share.